**Code review: a context editing request in the Anthropic Java SDK**

The pull request aims to enable context editing, a Claude API beta feature, on Claude Opus 5.6. It also adds a helper for a model released after the team's SDK version. The helper as submitted:

```java
MessageCreateParams params = MessageCreateParams.builder()
    .model(Model.of("some-new-model"))
    .maxTokens(1024L)
    .addUserMessage("Hello, Claude")
    .build();
```

**Comment 1, the helper.** This is valid. It can be shortened to `.model("some-new-model")`, a `String` overload that calls `Model.of(...)` internally and yields the same result. Builder methods taking enum-like types often offer such an overload. Please add a note to replace the string with the typed constant when an SDK release contains it, so we get auto-complete and deprecation warnings.

**Comment 2, imports for the beta call.** The new file imports `com.anthropic.models.messages.MessageCreateParams`. For context editing, take both `MessageCreateParams` and `BetaMessage` from `com.anthropic.models.beta.messages`, and go through `client.beta()`, where `client` is an `AnthropicClient`:

```java
BetaMessage message = client.beta().messages().create(
    MessageCreateParams.builder()
        .model(Model.CLAUDE_OPUS_5_6)
        .maxTokens(1024L)
        .addBeta(AnthropicBeta.CONTEXT_MANAGEMENT_2025_06_27)
        .addUserMessage("Hello, Claude")
        .build());
```

The `.addBeta(...)` line attaches the beta header that enables the feature, so it must stay.

**Comment 3, exception handling.** The description asks why the compiler demands no `try` block around a call made inside a lambda. The SDK deliberately has no checked exceptions. They add verbosity, they invite handling at a layer that can do nothing about the error, and the function coloring problem makes them awkward both to propagate and to use in lambdas. Put the handling at the layer of our service that can actually respond to a failure.